**Q: The Claude iPhone app costs nothing to download whatever plan I'm on, correct?**

Correct, according to Anthropic's launch announcement. The Claude iOS app launched on May 1, 2024, and Anthropic said it was available to download for free for all Claude users. Under a feature it called "Open access," Anthropic specified that users across all plans, including Pro and Team, can download the app free of charge. The app is distributed through the Apple App Store. The free download applies to the app itself; the Team plan announced the same day was priced at $30 per user per month.